Prompting best practices is Anthropic's guide to writing prompts for Claude models. It holds two kinds of advice: general prompting guidance, and model-specific prompting guidance that addresses particular models. A developer building on Claude Platform can therefore use one guide both to learn how to prompt Claude broadly and to look for advice tied to the model that the application calls.